Sign-ups look low on a Tuesday during an outage, and a product analyst wants to know how low they are compared with an ordinary day.

The charts reference in the claude-tag-oncall plugin for Claude Tag requires a comparator on every volume graph, the chart of the one metric an incident moved over time. There are two options. The first is the same weekday from a pre-incident reference week, drawn as a dashed grey overlay; for the analyst, that is a Tuesday before the outage. The second is a counterfactual band showing "what it would have been", used where one can be computed.

One condition applies to the band. If it cannot be measured, it gets a conservative floor and an "at least" label. The reference rules out a point estimate dressed up as a measurement.